`.addMcpServer(...)` on `AgentCreateParams.builder()` declares an MCP server for an agent in Claude Managed Agents (beta). In the Anthropic Java SDK its argument is a `BetaManagedAgentsUrlMcpServerParams`, imported from `com.anthropic.models.beta.agents` and built with a `name` and a `url`. The declaration holds no authentication. Credentials for the URL go in a vault that the session attaches.

```java
import com.anthropic.models.beta.agents.BetaManagedAgentsUrlMcpServerParams;

// On AgentCreateParams.builder()
.addMcpServer(BetaManagedAgentsUrlMcpServerParams.builder()
    .name("github")
    .url("https://api.githubcopilot.com/mcp/")
    .build())
```